Trusting only a subfolder of a git repository began to produce extra prompts in Claude Code on December 16, 2026, in every mode except auto mode. Trusting the top folder of the repository removed them, and when the top folder was your home directory, `--add-dir ~` did the job. Version 2.1.349 applied these prompts to Claude's `git status`, `git diff` and `git log`.